Comparing web, desktop and mobile usage of Claude by tallying load records from the Compliance API Activity Feed gives uneven numbers. Each app fetches content on its own timing, may do so in the background, and may show something from its cache without fetching. A tally will not line up with how many messages were sent or how many screens were seen. The records affected are the `claude_*_viewed` activities, including `claude_project_viewed` and `claude_file_viewed`.